**I heard that removals always go through on Claude Tag Bundles, whatever the organization's restrictions. Does that hold under zero data retention?**

Not for repositories or plugins. When an organization has a restricted compliance configuration, such as zero data retention, the Claude Tag API (beta, Claude Enterprise organizations only) answers a request that adds to a Bundle with `403` `compliance_configuration_restricted`. A replacement that only removes gets the same `403`, as every `POST` does.

Deleting a credential or a domain entry is different: the restrictions don't prevent it, although an organization that uses a customer-managed encryption key can get a `403`. Your Anthropic account team can confirm what your organization can change.